Marisol, a freelance translator on the Pro plan, likes the overview Claude gives of what she worked on and when she was busiest. She has been copying each one into a notes file by hand so she has her own copy.

That overview is the Claude monthly recap, a summary of your topics and usage patterns, available on Free, Pro, Max, and Ultra plans but not on Team or Enterprise. Marisol can stop copying the text, because saved recaps are part of the Claude data export. She exports her data on the web or in Claude Desktop, and the saved recaps come with it. There are exceptions: recaps she deleted are left out, and so are certain ones the app hides, such as a recap that a newer one for the same months replaced.